Getting the browser to return a Claude Code sign-in by itself, with no code to paste, requires that Claude Code can listen on `127.0.0.1`. In a sandbox, that depends on a policy that permits listening on local ports, so confirm the policy and retry the sign-in. You may still see `The browser can't return the sign-in to Claude Code automatically` in an environment where listening ought to work. In that case, send a report carrying your environment details with the `/feedback` command.